**Anthropic sales as the contact for authentication questions**

Anthropic's sales team, reached at anthropic.com/contact-sales, is the contact that the legal terms of the now-closed Claude Science desktop app name for questions about permitted authentication methods for a given use case. The app authenticated using OAuth tokens, a method intended exclusively for purchasers of Claude Pro, Max, Team and Enterprise plans and subject to restrictions that Anthropic may enforce without prior notice.